**`plugin_marketplace_validation_report`**

`plugin_marketplace_validation_report` is the object returned by both marketplace validation endpoints of the Claude Enterprise Plugins API, `validate_repository` and `validate_archive`. It says whether `marketplace.json` is well-formed, which plugins a synchronization would skip and why, and which plugins carry warnings. Faults in the content are delivered inside this report and do not produce HTTP errors. Even a repository or archive that cannot be read at all yields a successful request, with the report showing `valid: false`.